A small team behind a recipe-planning website wants visitors to log in with the Claude account they already have, and the founder asks whether the team can treat that login as a finished, stable product for launch day.

Signing in with Claude fits the goal, but it is a Beta Service. That means it is prerelease software, provided under the developer's agreement with Anthropic, such as the Commercial Terms of Service, and under the Service Specific Terms. During the beta, its endpoints, parameters, and behavior can change, and it might not be suitable for production use.

The recipe team should read those terms before committing. It should also plan the launch knowing that an endpoint or parameter that works today may be different later in the beta.